First result and late result are the async tools terms for when a `tool_result` block is sent on the Messages API. The first result of a call is the one in the `user` message right after that call. A late result is any later result for the same call. For example, "Started job 12. The tests are still running." can be the first result of a test run and "227 passed, 1 failed: test_login" a late result. Models older than Claude Opus 4.8 return a 400 error for a request with a late result.